**Code review: summarizing Claude Science allowlist and mirror updates**

The Python code under review reads entries from the `updates` array of a `ClaudeOrganizationSettingsUpdated` activity, fetched from the Compliance API (`GET /v1/compliance/activities`).

```python
def summarize(u):
    if u["type"] == "claude_science_network_allowlist_changed":
        hosts = u.get("current_value") or []
        return f"added hosts: {hosts}"
    if u["type"].startswith("claude_science_package_mirror_"):
        return strip_credentials(u.get("current_value"))
```

**Comment 1.** The label "added hosts" is wrong. This type signals that the hostnames on the organization's network allowlist for the standalone Claude Science desktop app changed, but `current_value` is the full saved list, built-in and custom domains included. Subtract `previous_value` to get the additions. The hostnames arrive in lowercase and some may start with `*.`.

**Comment 2.** `or []` merges two states. Null says that no list is saved and Claude Science's built-in allowlist applies. An empty array says that a list is saved and has no domains on it.

**Comment 3.** Mention in the output that this list applies to members while the organization manages the allowlist.

**Comment 4.** `strip_credentials` has nothing to remove. The conda channel and pip index mirror settings refuse a username, password, query string or fragment. The reported value is the HTTPS URL as saved, made of scheme, host, path and any non-default port.

Revised allowlist branch:

```python
before, after = u.get("previous_value"), u.get("current_value")
if after is None:
    return "reset: built-in allowlist applies"
if before is None:
    return f"list saved: {after}"
return f"added {set(after) - set(before)}, removed {set(before) - set(after)}"
```